A truncated key, a key without access, and an organization without the feature can all block a first attempt to list Safety Cases on Claude Platform. Rule them out in that order after a 401, 403, or 404. Confirm that the complete key went out with the request, then put a freshly created Console Admin API key in `ANTHROPIC_ADMIN_KEY` and retry. Should the fresh key also draw a 403 or 404, the cause is that the organization doesn't have the beta Safety Cases API available.